**`PermissionRequest` and prompt hooks**

`PermissionRequest` is a Claude Code hook event that accepts prompt hooks (`type: "prompt"`), but a prompt hook cannot refuse the request through its usual verdict. When the evaluating model returns `ok: false` on this event, the request is not denied. To deny an approval from a hook, use a command hook that returns `hookSpecificOutput.decision.behavior: "deny"`.